**Which pip command gets me the library for calling Claude on Bedrock from Python?**

Install Anthropic's Python SDK together with its Amazon Bedrock support:

```bash
pip install -U "anthropic[bedrock]"
```

The SDK is Anthropic's library for calling Claude from code, and the `[bedrock]` part of the package name asks for its Amazon Bedrock support. After it's installed, you can import the client for Claude in Amazon Bedrock through the bedrock-mantle endpoint:

```python
from anthropic import AnthropicBedrockMantle
```

This setup calls for Python 3.10 or later, along with an AWS account and the AWS CLI for signing in. You won't need an Anthropic API key.